The Claude Tag triage instruction is a message posted a single time in a support team's escalations channel. It does not need repeating per ticket. From then on, with proactive replies on for the channel, Claude sets a severity and an owner on each new escalation and posts them in that escalation's own thread. It does this whether or not anyone tags Claude on the escalation.